**Q: I assumed we'd have to hook up Jira before Claude Tag could triage our request channel. Is that a prerequisite?**

It isn't. Claude Tag request triage runs on Slack content alone, with no connections at all. Two kinds of connection are optional additions:

- **Knowledge and docs**, such as Google Drive or Notion. This lets Claude read past decisions that the team keeps in a doc, or a runbook, which is the team's document of settled answers.
- **Issue tracking**, such as Linear or Jira. This lets Claude file routed items as tickets.

A Jira connection therefore matters only if you want tickets filed. Without it, Claude still answers in-thread, flags duplicates and routes requests to owners.